**Selection and targeted editing in Claude for PowerPoint**

Claude for PowerPoint provides a built-in chat interface for refining slides without leaving PowerPoint. Through it a user can add new slides, edit individual sections and elements, and turn text-heavy slides into native PowerPoint visuals and charts. Editing depends on selection: Claude knows which slide and which object the user has selected, so a targeted edit consists of selecting the content and giving an instruction. Three sizes of selection show the pattern.

*A whole slide.* With a slide selected, a request for one more data point, such as how AI is reducing fraud losses for neobanks, produces a new bullet in the correct text box. The bullet follows the existing formatting, the rest stays as it was, and Claude reports where the added data came from.

*One section of a slide.* Consider a dense regulatory slide with four subsections: open banking, real-time payments, digital assets, and compliance. If the user selects only the compliance and data governance section and asks Claude to condense it into one line that captures the key point, Claude rewrites that section alone. The other three sections are left untouched.

*A single object.* The same slide carries the generic title "Regulatory Landscape." Selecting the title and saying "Make this title more specific to the story we're telling" led Claude to change it to "Regulation as a Growth Catalyst," with the body content unchanged.

This precision matters when polishing a deck for a specific audience, because fixing one headline or tightening one paragraph does not require regenerating the entire slide.